`./scripts/mock` runs the mock API server on its own, according to the `CLAUDE.md` of anthropic-sdk-typescript. It serves `scripts/mock-spec.json.gz` unless it is given a spec path or URL, and the `--daemon` flag runs it in the background:

```sh
./scripts/mock --daemon
```

Where this script exists, `./scripts/test` starts a mock API server on port 4010, unless one is already up or `TEST_API_BASE_URL` is set. The mock server needs Node.